**`HOST` and `/webhooks/sentry` before deploying Sentry autofix**

`HOST` sets the address the Sentry autofix quickstart's server binds to, and `/webhooks/sentry` is the path where Sentry deliveries arrive. Before you deploy this Claude Managed Agents quickstart, its README advises exposing only `/webhooks/sentry` through your tunnel or proxy. It also advises leaving the bind address on loopback:

```
HOST=127.0.0.1
```

The exception is when you have put auth in front of the other routes. The advice exists because `GET /`, which lists started fixes and the agent's summaries, has no auth.